A newsroom fact-checking panel sends article text to Claude with citations enabled, and the front-end developer needs to know which fields to read to underline the supporting sentence.

For a plain text document, each Claude API citation has type `char_location`:

```json
{
  "type": "char_location",
  "cited_text": "The exact text being cited",
  "document_index": 0,
  "document_title": "Document Title",
  "start_char_index": 0,
  "end_char_index": 50
}
```

`cited_text` carries the passage itself. `document_index` identifies the article by its 0-indexed position among all document blocks in the request, and `document_title` gives its title. `start_char_index` is 0-indexed, and `end_char_index` is exclusive, so the values 0 and 50 cover characters 0 through 49. An underline that treats the end as inclusive would run one character too far.